**Q: When do I `break` out of the stream loop? Claude Managed Agents, session created with `async_tools={"type": "enabled"}`.**

On any idle except a `requires_action` one. That rule is known as the idle-break gate, and it's the same with async tools as without them. When `session.status_idle` arrives with `requires_action`, stay in the loop and go on reading events. Any other idle is your signal to stop. What async tools do change is when you answer calls: the session stays `running` while other work can continue, so an idle might never come for a call that waits on you. Handle calls as their tool-use events arrive, and use idle events to decide whether to keep reading or leave.